**What are `HUMAN_PROMPT` and `AI_PROMPT`, and can I keep them?**

*Junior dev here. An old utility in our Python repo uses these constants next to something called `max_tokens_to_sample`. We're bumping `anthropic` to 1.x this sprint.*

Those names belong to the Text Completions API, which the `anthropic` Python SDK no longer includes as of 1.x. That utility has to be edited as part of the upgrade. Four strings reveal Text Completions code:

- `completions.create`
- `HUMAN_PROMPT`
- `AI_PROMPT`
- `max_tokens_to_sample`

Search the upgrade scope for all four, including tests, README snippets and notebooks, and skip virtualenvs and vendored code. Confirm that each hit is really an Anthropic SDK use before editing it, since unrelated uses of the same name stay unchanged.